After turning on reuse of a long style guide in a greeting-card copy tool, a developer is surprised that the first request of a session costs more than it did before. The tool runs on Claude Sonnet 4.6, and the guide is 40,000 tokens.

This is how prompt caching is priced on Claude Sonnet 4.6: storing content costs extra, and reading it back costs little.

| Token type | Price per million tokens | 40,000 tokens |
| :-- | :-- | :-- |
| Base input | $3 | $0.12 |
| 5-minute cache write | $3.75 | $0.15 |
| 1-hour cache write | $6 | $0.24 |
| Cache read | $0.30 | $0.012 |

A 5-minute write followed by one read totals $0.162, against $0.24 for sending the guide twice as ordinary input. A write that is never read is simply more expensive than plain input. The $0.30 read price belongs to Claude Sonnet 4.6; other models differ.